During an on-call shift at a university, Fatima sees requests to the root of a newly deployed endpoint coming back with different status codes, and she needs to know what each one means.

The endpoint runs the Claude Tag gateway sample (anthropics/claude-tag-wif-gateway-sample), whose readiness routes, `GET /` and `POST /`, run the same token validation and principal mapping as every other route. A principal is the local identity that the config assigns to a verified agent. The responses are:

- `{"ok": true}` for an agent that maps to a principal
- 403 for a valid token with no mapping
- 401 for any other token failure
- 503 if the issuer's key set cannot be fetched

A 403 therefore points Fatima to the mapping config, a 401 to the token itself, and a 503 to the fetch of the issuer's signing keys.